Before handing in her notice at a bike-share company, a developer lists everything that runs on credentials she made. One item is a script that asks Claude to sort station repair reports. She created its secret with her own account linked and wonders what happens to it after her last day.

That secret is a personal Developer API key. It acts as the person who owns it, with that person's roles. It works either in one workspace or in the workspaces where the owner's role allows API use.

A personal key stops working when the owner leaves the organization or is removed from it, so the repair script will lose access to the Claude API once she's gone. If the team wants to keep the script as a shared workload, an organization admin can create a service account key for it, which doesn't depend on one person staying.